**Q: Subagents, workflows, advisor: three names in Claude Managed Agents. Are these three ways of delegating?**

Only two of them hand work off. In Claude Managed Agents (beta), the agent that a session runs has these options:

- **Subagents:** the agent delegates tasks itself and reads the report that each subagent returns.
- **Dynamic workflows:** the agent writes a workflow, which is a program that runs many agents in the background and combines their results.
- **Advisor:** the agent asks an advisor model for guidance but continues doing the work itself.

So the advisor supplies judgment rather than taking over tasks. The `multiagent_20261001` type allows all three together. On Amazon Bedrock, that type and advisor models are not available.